Portfolio data, market analysis, financial models and predictive maintenance insights can all be queried in natural language through one plugin in the Claude marketplace. Its intended users are investment, property and asset management professionals, who phrase what they want to know in ordinary words. The plugin that serves this audience is called Yardi Virtuoso.